Dropped handoffs are the commonest break when an agent system is restructured, but eight more are worth expecting: lost rule, shortcut, wrong pick, unwanted write, lost thread, unhappy path, cost creep and route drift. Claude notes which eval tasks would catch each, writing "none" where nothing would. A break that does not apply needs no task; with no multi-turn domain there is no lost-thread task. Checks on which agent or tool ran are ruled out as gap fillers because the next change breaks them. Anthropic's single-agent-loop-kit skill keeps the answers in the "Break map" table of `PLAN.md`.